# The Effort Setting in Claude Chat and Cowork

Effort is a setting in Claude Chat and Claude Cowork that controls how thoroughly Claude works through a task on its own before it returns an answer. It does not fix a set amount of work. Claude still sizes its work to the problem it is given, and effort shifts that baseline up or down. The setting acts as a behavioral signal: a lower level directs Claude toward doing less, and a higher level gives it more room to try things and verify them.

**At higher effort**, Claude thinks longer, makes more tool calls and checks more of its work. Before the first reply appears, it may try an approach, look over its own output and redo whatever didn't work.

**At lower effort**, Claude takes a quicker, more direct pass. Its thinking is briefer, it runs fewer checks, and the answer comes back sooner.

## Where tokens come in

On claude.ai, the usage limit for both Chat and Cowork is measured in tokens, the small units of text that Claude processes. Every activity draws from that limit, including reading the prompt, processing files, thinking and writing the response. Thinking that happens before the reply therefore counts just as the reply itself does.

This connects effort directly to usage. A lower setting means fewer tokens, so each task spends less of the limit. Raising effort does the opposite: Claude uses more tokens, each task takes a larger share of the limit, and the answer takes longer to arrive. The same extra thinking, tool use, checking and revision that make a high-effort answer more thorough are what make it slower and more expensive against the limit.